**Am I locked into a partner's driver with the SDK computer toolset?**

*We have in-house Python code that controls our virtual desktops, and I'd rather not replace it.*

You aren't locked in. The computer toolset in the Claude SDKs accepts either a partner's driver or one you write yourself in Python or TypeScript, so you can build a driver around your existing Python code. Whichever you pick, the SDK runs the loop and calls the approval callback that you pass to it.

This toolset class is in beta, exists in the Python and TypeScript SDKs, and is for the `computer_toolset_20260801` version of the computer use tool. Handling Claude's `tool_use` calls yourself, without the class, remains an option.